Seasonal staff at a travel agency keep asking their supervisor, Inés, which model in the list they should choose for itinerary emails, and some pick the highest settings by habit. The agency's analysts still need the full list.

Role-level limits in Claude Enterprise fit this case. A custom role can be given a subset of models, and its members see only those in the model picker. Haiku models are always available, so they stay in the list. The role can also cap the highest effort level that its members can pick on each model; effort is how much work the model puts into a response, and more of it costs more tokens.

These limits apply only to Custom roles. The agency's administrator makes sure the seasonal staff are on a Custom role, then narrows its models and caps effort there.